**Reading a "ZDR" label on a Claude feature page**

If a Claude feature page mentions "ZDR" with no qualifier, and the page is not part of the Enterprise Frontier Safeguards guide, the statement is about legacy zero data retention (Legacy ZDR). It should not be taken as a statement about the newer arrangement. This reading rule holds while that newer arrangement rolls out. Its name is Enterprise Frontier Safeguards zero data retention, or EFS ZDR, and Anthropic offers it in beta.